**Exercise: sorting a queue of Claude Tag requests**

A Claude Enterprise organization sets its Claude Tag configuration with scripts that call the beta Claude Tag API. It has also turned on read-only mode, the organization setting that limits manual changes in claude.ai and Slack. Six requests are waiting. For each, decide whether a person can simply do it by hand. The refusals below hold subject to the exceptions in the Claude Tag read-only mode rules.

| Request | Outcome for a person while the mode is on |
|---|---|
| Turn Claude off in the design channel | Refused |
| Pick a different model for Claude | Refused, like other setting values such as instructions |
| Set up a new channel in claude.ai's administrative settings, or remove an old one | Refused |
| Detach a Claude Tag Bundle | Refused, and so is attaching one |
| Edit what an existing Bundle holds | Allowed |
| Disconnect an unused Slack workspace in claude.ai | Refused |

Two rows need more thought than the others.

The Bundle edit is allowed, and that has a consequence. Bundles give Claude access to things such as repositories, so a permitted edit can widen what Claude reaches even though the mode is on.

The workspace request cannot be passed to the scripts. Disconnecting a workspace is one of the changes that the Claude Tag API can't make either. The requester needs an organization owner, who has to turn read-only mode off before the workspace can be disconnected. No manual change is refused from then until an owner turns the mode back on.